**Our users fire off several messages while the agent is still busy. Does Claude Managed Agents drop those or shuffle them?**

Neither. A Claude Managed Agents session accepts events while it is `running` or `idle`, and messages are queued and processed in order. Two states are stricter. A session waiting on your client (`stop_reason: requires_action`) or paused at its budget (`budget_reached`) accepts only settle events, which resolve work already in progress instead of starting new work: `user.tool_confirmation`, `user.tool_result`, `user.custom_tool_result` and `user.interrupt`. Check for those two stop reasons before forwarding a new chat message. One relaxation applies: with async tools, a session that is waiting on your client usually accepts a `user.message` too.